**Choosing which search service Claude uses**

A newsroom's IT lead, Tomás, already pays for a Tavily account and wants reporters' searches in Claude Desktop on 3P (third-party) to go through it. He has drafted an entry in the `managedMcpServers` configuration key with `server` set to `websearch`, which turns on the bundled web search connector, but nothing in his draft names a search service.

The missing piece is `provider`, a required field of every `websearch` entry. It accepts exactly four values: `brave`, `tavily`, `exa` or `custom`. Tomás picks `tavily`:

```json
{
  "name": "newsroom-search",
  "server": "websearch",
  "provider": "tavily",
  "headersHelper": "/opt/news/tavily-auth.sh"
}
```

The API key comes from the `headersHelper` script, which prints the auth header. A team running its own search endpoint would choose `custom` and give its address in `customUrl`. On the Anthropic API or Vertex the connector is not needed.